Dele administers Microsoft accounts for a logistics company whose dispatchers tried an AI email add-in during its trial period. When he reads that the beta is over, he expects a chore: reinstalling it for everyone, reviewing permissions, and approving it again as administrator.

He can skip all of that. When Claude for Outlook, the Claude add-in for the Outlook inbox and calendar, moved from public beta to general availability, Anthropic said that people already using it didn't need to do anything. The reason is that three things work as they did in beta: installs, permissions, and Microsoft admin consent, the approval that a Microsoft administrator gives to an add-in. The dispatchers carry on with the add-in they already have.